**Reusing MCP server tools in a Java agent**

*We already run an MCP server that exposes about a dozen tools. I've blocked out two days to write code that translates each one into something the Claude Java SDK's tool runner can execute. Any tips before I start?*

Skip that work. The Java SDK can already turn an MCP server's tools into runner tools, meaning tools that the beta tool runner executes while it drives the loop between Claude and your functions. The same conversion exists in every SDK that has the runner: Python, TypeScript, Java, Go, Ruby, PHP and C#. A hand-written bridge would duplicate it. Rust falls outside this group, since it has no tool runner and uses a manual loop.